**If I paste a PR URL from another repository, will `--worktree` fetch from there?**

I assumed that giving Claude Code's `--worktree` flag a full pull request URL makes it fetch from the repository in that link. True?

No. Claude Code disregards both the host and the repository named in the URL. The fetch goes to your `origin` remote, so a link to a different repository doesn't redirect it.

When `origin` is on one of these two hosts, that host determines which ref Claude Code requests:

- On github.com, it fetches `pull/<number>/head`.
- On gitlab.com, it fetches `merge-requests/<number>/head`.

Other hosts, including GitHub Enterprise and self-managed GitLab, follow a separate rule that depends on whether you passed a pull request URL, a merge request URL, or a `#` number.